Developers who build Workday Extend apps and work in the Claude Code command-line interface can reach Workday's own development agent from there. The connection comes from a plugin that makes Workday Developer Agent usable inside a Claude Code session, so that requests about an Extend app can be typed to Claude. In the Claude plugin marketplace, that plugin appears under the name Workday Developer Agent for Claude.